The `CMA_STORE__CREDENTIALS_ENCRYPTION_KEY` line in the new `.env` is what the old release lacks when a Docker Compose rollback of self-hosted Claude Managed Agents logs `no encryption key is configured`. The fix has four steps:

1. Copy that line into the old `.env`.
2. Run `docker compose down` in the old Compose directory.
3. From the new Compose directory, start the server and encrypt any secrets that are still unencrypted.
4. Redeploy the old release.

Step 3 is required because unencrypted secrets can't be used by a server that has a key.